**`Esc` while `UserPromptSubmit` hooks are checking a prompt**

Pressing `Esc` in Claude Code, or otherwise interrupting the session, while `UserPromptSubmit` hooks are still checking a prompt stops the check, and Claude never receives the prompt. Text you typed at the terminal goes back into the prompt input. Resend it and the hooks check it again. One exception applies: if a hook blocks the prompt at the very moment you interrupt, the block holds. You see that hook's block message, and the text isn't restored to the input.